**Q: In Coinbase's support chatbot, Claude only generates the final reply, correct?**

Not only that. Anthropic's case study describes Coinbase's customer support chatbot as an agentic system that uses Claude for three jobs: query rephrasing, response generation and output styling. Generating the response is therefore one of three tasks, alongside rewording the query and styling the output. The system also has robust financial compliance guardrails. According to the case study, the chatbot increased automation at the cryptocurrency exchange, resolving more inquiries without human intervention.